**Format rules for `ref` in Validate Plugin Marketplace Repository**

The `ref` body parameter of Validate Plugin Marketplace Repository (Plugins API, Claude Enterprise organizations) selects a branch or commit to check. It causes a 400 when it is an empty string, is longer than 255 characters, contains `..`, or contains a character other than ASCII letters, digits, `.`, `_`, `-`, `+` and `/`. Any other value that is not a 40-character SHA is read as a branch name. If no such branch exists, the response is a report with `valid: false`, not a 400.